How many folders should the setup script make? A developer at a car-wash chain is preparing a Linux host for an agent that tracks equipment faults, with saved notes for each site, and her draft creates one folder per notebook.

The answer for memory stores in self-hosted Claude Managed Agents (beta on the Claude API) is one: the parent directory. Before starting the worker, the process that mounts the stores on her host, she creates it and hands it to the user the worker runs as:

```bash
sudo mkdir -p /mnt/memory && sudo chown "$USER" /mnt/memory
```

The per-notebook lines must go. The worker makes each store's directory itself, such as `/mnt/memory/user-preferences`, and it fails the work item it claimed if anything already exists at that path. An empty directory counts.

This command is for hosts other than macOS. A Mac has a read-only root volume and needs a separate setup.